Imagine a product review class whose star rating has to fall between 1 and 5. With structured outputs on the Claude API, where the response conforms to a JSON schema, the Claude PHP SDK lets that rule live on the property it governs. The bounds and a short explanation are written as named arguments in an attribute above the declaration:

```php
use Anthropic\Lib\Attributes\Constrained;

#[Constrained(description: 'Star rating', minimum: 1, maximum: 5)]
public int $stars;
```

The attribute doing this work is `#[Constrained]`, imported from `Anthropic\Lib\Attributes\Constrained`. Numeric bounds like these are checked by the SDK, not enforced by the API.